`Anthropic::Internal::Type::BaseModel` is the class from which all parameter and response objects in the Anthropic Ruby SDK inherit. It allows any field, including an unknown one, to be read with bracket syntax. Ruby pattern matching works on these objects too, and it can destructure known fields. Below, `obj` is any such object and `prop` is a field name.

```ruby
obj[:prop]          # any field, known or unknown
obj => {prop: prop} # destructures a known field
```